`--trust-workspace` is a flag of `claude ultrareview`, the Claude Code subcommand for the research preview ultrareview cloud review, and requires v2.1.309 or later. It trusts the current folder for that run only, without asking, so a script or CI job can review an untrusted checkout instead of exiting with `Error: Workspace not trusted`. It takes no value, so a PR number or base branch comes first:

```bash
claude ultrareview 1234 --trust-workspace
```

Trust a folder only if you trust its code, because git and Claude Code can then run programs named in its git configuration and project settings.